**`run_spawn_lead` and its `finally` block**

`run_spawn_lead` is the runner for dynamically spawned subagents in the Claude Cookbook recipe "Async multi-agent orchestration" (June 2026), written in Python with the Anthropic SDK and asyncio. It keeps spawned helpers in a `helpers` dictionary mapping names to `asyncio.Task` objects, and it wraps the lead agent's `run_agent` call in `try`/`finally`. The `finally` block cancels each task still in the dictionary and then awaits all of them, passing `return_exceptions=True`.

```python
finally:
    for t in helpers.values():
        t.cancel()
    await asyncio.gather(*helpers.values(), return_exceptions=True)
```